Code that still calls the preview release of Claude Mythos on the Claude API has a designated replacement. The identifier `claude-mythos-preview` is succeeded by `claude-mythos-5-2`, which is Claude Mythos 5.2 and is open only to verified organizations. Anyone who asks for "mythos preview" by name should be pointed to that newer ID instead of Claude Mythos Preview.